**`"standard"` belongs to server-side entries, not middleware entries**

`speed: "standard"` is a value for server-side fallback, in which the Claude API itself retries a refused request and runs that entry's attempt at standard speed. Don't carry it over to client-side fallback, where the SDK's refusal fallback middleware does the retrying. There, each entry should set `speed` to `null`, which takes the `speed` field out of the retry. In Python, null is written `None`:

```python
BetaRefusalFallbackMiddleware([{"model": "claude-opus-4-8", "speed": None}])
```